**Git worktrees are a real pain in our repo. Can a Claude Code background session just edit my working copy directly?**

It can, using a setting that Claude Code 2.1.143 (May 15, 2026) added. Set `worktree.bgIsolation` to `"none"`:

```
worktree.bgIsolation: "none"
```

With that value, background sessions edit the working copy directly, without going through `EnterWorktree`. The option was meant for repositories where worktrees are impractical, which matches your situation. Keep in mind what you're choosing: the background session's edits land in the working copy itself instead of in a separate worktree. Check `claude --version` to confirm that you have 2.1.143 or later.